The Privacy Currency Watch in Anthropic's privacy-legal plugin, last verified on 2026-05-10, lists four major changes made by the 2025 Amendments to COPPA, the children's online privacy rule (16 CFR Part 312). Biometric identifiers and government IDs are now "personal information". Third-party disclosure tied to targeted advertising requires separate verifiable parental consent. A written information security program is mandatory. Indefinite retention is prohibited. The file says to verify these points on the FTC's COPPA page.